**Who kicked off this session?**

*Hi all! Several of us share a workspace, and I spotted a Claude Managed Agents session that I don't remember launching. Is there a quick way to find out who started it, ideally without touching the API?*

Open the **Sessions** page in the Claude Console at `platform.claude.com/sessions` and read the **Created by** column, which shows who started each Managed Agents (beta) session.

That page lists every session in the workspace, with status, agent, token usage, cost, creator and creation time, so you can check when the session began and what it has cost in the same place. Selecting a session opens the session viewer, which only Developers and Admins can access.